**Pull request description: port the task runner to Claude Managed Agents (Python)**

*Removed.* The runner's `while True` block is gone. On each pass it called `client.messages.create(model="claude-opus-5-6", max_tokens=1024, messages=messages, tools=tools)` and appended `response.content` to the history with the assistant role. It exited when `response.stop_reason == "end_turn"`. In every other case it executed each `tool_use` block and appended a user message holding `{"type": "tool_result", "tool_use_id": block.id, "content": result}`.

*Added.* The replacement uses Claude Managed Agents, which is in beta. `environment` is an existing environment object and `task` is the task text.

```python
agent = client.beta.agents.create(
    name="Task Runner",
    model="claude-opus-5-6",
    tools=[{"type": "agent_toolset_20260401"}],
)

session = client.beta.sessions.create(
    agent={"type": "agent", "id": agent.id, "version": agent.version},
    environment_id=environment.id,
)

with client.beta.sessions.events.stream(session.id) as stream:
    client.beta.sessions.events.send(
        session.id,
        events=[{"type": "user.message", "content": [{"type": "text", "text": task}]}],
    )
    for event in stream:
        if event.type == "session.status_idle":
            break
```

*Notes for reviewers.*

1. The agent definition carries a name, the model and the built-in toolset, which is selected by the type `agent_toolset_20260401`.
2. The session receives a reference to that agent, made of its ID and version, plus the ID of an environment. Model and tools are not repeated here.
3. The stream is opened first, and the `user.message` event is sent from inside the `with` block.
4. The exit test changed. A session emits `session.status_idle` when the agent has nothing more to do, so that event now plays the part that `end_turn` played in the old loop.